Marcus, a freelance developer, is wary of contracts that take ownership of his work. Reading the terms attached to one of Anthropic's public repositories, he wants to know whether signing would mean handing his code over for good.

The claude-code-playground Individual Contributor License Agreement (CLA) v2.2 grants a license and leaves the rest with the author. Its wording is: "Except for the license granted herein to the Company and recipients of software distributed by the Company, You reserve all right, title, and interest in and to Your Contributions." The Company is Anthropic, PBC. A signer like Marcus would therefore keep right, title and interest in what he wrote, subject to one exception: the license that the agreement gives to Anthropic, PBC and to those who receive software it distributes.